For a month, a car-wash chain's self-hosted Managed Agents server ran with no `mail` settings while daily checks flagged several sessions of its membership-support agent. The settings are now in place, and Bilal is waiting for a catch-up message about that backlog.

None will come. Risk detection, the feature that reviews sessions and flags high-risk ones, never emails about sessions that a daily check found while the server had no `mail` settings. Emails cover new high-risk sessions that a daily check finds once the settings exist.

Bilal also dismissed one flagged session last week and wonders whether it will show up in an email. A dismissed session is emailed about only if a later review flags it again.